**How should tool use look in the trace files that the built-in hillclimb adapter reads? Nested in the assistant message?**

Keep it flat. The built-in adapter, the code that turns an eval run directory into hillclimb state (schema v2) for `report.html`, reads `traces/<id>.json` directly as a `Turn[]` list, where a `Turn` is one transcript entry. Each tool call is a separate entry shaped `{role: "tool_call", name, content}`, and each tool result is a separate entry shaped `{role: "tool_result", content}`. The `content` of these entries is a string holding the pretty-printed arguments or result.

```json
[
  {"role": "user", "content": "Weather in Oslo?"},
  {"role": "tool_call", "name": "get_weather", "content": "{\n  \"city\": \"Oslo\"\n}"},
  {"role": "tool_result", "content": "4 C, rain"},
  {"role": "assistant", "content": "It is 4 C and raining."}
]
```